# Footnotes for a bar chart of Security posture results

A stacked bar chart built from the Compliance API's Security posture response (`GET /v1/compliance/organizations/{organization_id}/security_posture`) has one bar per `section` and one color per `rating`. Each entry in `controls` carries both fields, along with a `status` that gives the reason for the rating. Readers who know the Security posture page will misread the chart unless it carries notes like these.

1. **Bars.** Each bar is a `section` value, such as `identity_access`, which is the only grouping field in the response. The page arranges controls by product and does not derive its groups from sections alone. The bars therefore differ from the page's rows, and those rows cannot be reconstructed.
2. **Passed.** This segment contains controls with an accepted risk in effect, not only controls that meet the recommended value. A separate shade for `failed_check_accepted_risk` and `attested_accepted_risk` keeps them visible.
3. **Failed.** Controls attested as Failed (`control_failed`) are included. So is any failing automatic check that has a Completed attestation in effect, which the page displays as Passed. This segment can be longer, and the passed segment shorter, than the page suggests.
4. **Not attested.** Entries with the status `attestation_not_enabled`, where nobody can attest, are rated `not_attested` here and appear on the page as Descriptive.
5. **Descriptive.** A control whose setting could not be read lands in this segment with the status `not_evaluated`, so the chart should state how many there are.
6. **Not drawn.** Some controls that the page counts are absent from the response and are not identified in it, so the passed number and the total can both fall short. The chart does not treat them as Passed. A comparison of `id` values with earlier responses flags a control that dropped out, but a control that no response ever listed stays undetected.